Claude Code provides integration with popular development environments, according to Anthropic's Code Modernization Playbook. The environments it names are Visual Studio Code, JetBrains IDEs and Neovim. The playbook mentions these integrations while discussing flexible deployment, one of the capabilities it tells organizations to assess when they choose an agentic coding solution for code modernization.